# How to write a Seedance 2.0 R2V segment prompt with QuickDesign

The QuickDesign skill (quickdesign plugin, anthropics/claude-plugins-community repository) supplies a compact skeleton for prompting Seedance 2.0 Reference-to-Video, or R2V. In it, `@Image1` is the label for the first image passed with `--reference-image`.

```
@Image1 in the same exact setting throughout.
<one-sentence action/state for this segment>.
He/She/The person says: "<verbatim quoted speech for this segment>".
No music score. No subtitles or on-screen text.
Vertical 9:16 format.
```

1. **Open with the anchor line** and follow it with a single sentence of action. When several products appear, add `The held product matches @Image2 / @Image3 exactly.`
2. **Leave the camera alone.** Phrases like "slowly zooms in", "pans across" and "static hold" cause defects, the skill warns. Seedance 2.0 R2V creates natural micro-motion by itself, including breathing, gestures and head turns, and explicit camera verbs replace it with motion that feels mechanical.
3. **Quote the dialogue verbatim.** Quoted speech triggers two side effects, which the fourth line of the skeleton cancels.
4. **Keep `No music score.`** Without it, Seedance 2.0 R2V defaults to layering a music track beneath the voiceover. Do not go on to list the ambient sounds you want kept, since over-prescribing makes the audio feel scripted.
5. **Keep `No subtitles or on-screen text.` in every prompt.** Otherwise the model burns captions into the pixels, and the skill reports that these are hallucinated, with partial sentences, paraphrased words and wrong timing.
6. **Add real captions afterward if you want them.** Run `quickdesign video subtitle` once generation is finished. Its dedicated endpoint performs real ASR (automatic speech recognition).